A ski-rental shop's Go backend talks to an inventory server that speaks MCP (Model Context Protocol). Whenever that server gains a tool, a developer copies its input schema into a new struct and writes a function that reshapes its replies for Claude. That adapter layer is unnecessary. The Anthropic Go SDK turns an MCP server's tools into tools for its beta tool runner, the helper that drives Claude's tool use loop automatically, and neither schemas nor results should be converted by hand.

Fetch the package first:

```
go get github.com/anthropics/anthropic-sdk-go/v2/mcp
```

Then `mcp.NewBetaTool(mcpTool, session)` takes one tool listed by the server, plus the open MCP session, and returns a tool for the runner together with an error to check. The session has to remain open until the runner is done. A remote server that the Claude API can reach is a case for the MCP Connector.